Ten minutes is the time listed for the one quiz that a learner meets in the Claude Academy course "Introduction to evals". It stands between the final lesson and the completion badge, which is the next item and the last one in the course outline. Claude Academy titles it simply "Course quiz", and there is no second quiz in the course.